Claude.ai and Claude Code suit different optimization jobs, according to Anthropic's article "Optimize code performance quickly" (October 6, 2025). Claude.ai, the web interface, is recommended for investigating a specific slow function, validating an optimization approach, or getting quick analysis without environment setup. The article calls its browser interface ideal for sharing optimization ideas or getting second opinions on performance tradeoffs. Claude Code, the agentic terminal tool, is recommended for performance challenges that span multiple files or require architectural changes.